Half a second (0.5 seconds) is the built-in delay between one labeling operation and the next in the Accounting Email Listener, the Python Gmail labeler from the email-agent demo of the anthropics/claude-agent-sdk-demos repository. If rate limiting occurs anyway, the Google Cloud Console shows the API quotas, and the remedy is a longer pause. The place to raise that delay is the script's `run_once()` method.